**Q: Rank the three prompt cache options for me when waits are long, say 45 minutes. Numbers, please.**

In Anthropic's tests the order was identical on both models. Mean USD per 5-issue triage session with 45-minute pauses:

| Setting | Claude Fable 5.2 | Claude Fable 5.1 |
| --- | --- | --- |
| 1-hour cache | $0.53 | $0.59 |
| 5-minute cache with keep-alive requests | $0.65 | $0.71 |
| Plain 5-minute cache | $1.43 | $1.68 |

A keep-alive request resends the unchanged prefix with `max_tokens: 0` to refresh the cache. The keep-alive row leaves out sessions that lost such requests, to timeouts on Claude Fable 5.2 and to rate-limit refusals on Claude Fable 5.1.